Fatima's recruiting app finishes browser sign-in and holds a valid access token, but candidates' interviewers still have to find and open the app in Zoom by hand. She would like the browser to hand them straight over.

A deeplink, a URL that opens the app in the Zoom client, solves this. The Zoom Apps SDK OAuth reference in the Zoom plugin (Anthropic's knowledge-work-plugins repository) says to request one after web OAuth:

```javascript
const response = await axios.post('https://api.zoom.us/v2/zoomapp/deeplink',
  { action: '' },
  { headers: { 'Authorization': `Bearer ${accessToken}` } }
);

const { deeplink } = response.data;
```

The request is a POST whose body is `{ action: '' }`, an empty action string, and it is authorized with the access token in a Bearer header. The response data contains a `deeplink` field. Fatima's backend redirects the user to that URL, which opens her app in the Zoom client.